A value of `0` for `web_fetch_requests` does not show that an agent in Claude Managed Agents (beta) never fetched a page. Web fetch is unmetered and carries no per-request charge, so the counter stays at zero. Web search differs: its requests are priced per request into list cost and counted in `web_search_requests`. Both counters exist for pricing and belong to `server_tool_use` in the session's `usage`.